The investment-proposal skill in Anthropic's anthropics/financial-services repository includes a one- to two-page part called "Expected Outcomes". It presents projected growth scenarios (conservative, moderate and optimistic), the Monte Carlo (simulation-based) probability of meeting the prospect's goals, and risk metrics, namely max drawdown and volatility. Two items are conditional: income projections appear if the prospect is retirement- or income-focused, and a comparison to the current portfolio appears if that portfolio is known.